Tool definitions, supplied in the `tools` list of a Claude API request, render ahead of `system`. Prompt caching covers the rendered prompt up to a breakpoint, so a `cache_control` marker on the last system text block takes in the tools as well as the system prompt:

```json
"system": [
  {"type": "text", "text": "<agent instructions>", "cache_control": {"type": "ephemeral"}}
]
```

Being part of that prefix has a consequence: a different tool in the list invalidates this breakpoint and any that come later.